`mcp_servers`, `mcp_server_url` and `token_endpoint` are where URLs need filling in after an import with the Anthropic Terraform provider. The first belongs to each agent, and the other two belong to vault credentials. URLs are sensitive, so the configuration produced by `terraform plan -generate-config-out=generated.tf` leaves them `null`. Enter the real values in `generated.tf` before running `terraform plan` and `terraform apply` to finish the import.